A graduate student's literature tool has four complaints against it: searches stray beyond trusted sites, results ignore a US audience, an ad host gets opened, and long pages flood the context. Claude Managed Agents (beta header `managed-agents-2026-04-01`) addresses all four in the agent toolset's `configs`. With the Python SDK:

```python
client = Anthropic()

agent = client.beta.agents.create(
    name="Research Agent",
    model="claude-opus-5-6",
    tools=[
        {
            "type": "agent_toolset_20260401",
            "configs": [
                {
                    "name": "web_search",
                    "allowed_domains": ["docs.example.com", "arxiv.org"],
                    "user_location": {
                        "type": "approximate",
                        "country": "US",
                        "timezone": "America/Los_Angeles",
                    },
                },
                {
                    "name": "web_fetch",
                    "blocked_domains": ["ads.example.com"],
                    "max_content_tokens": 50_000,
                },
            ],
        }
    ],
)
```

On the search entry, `allowed_domains` confines `web_search` to two sites and `user_location` localizes the results. On the fetch entry, `blocked_domains` puts the ad host out of reach, while `max_content_tokens` caps how much fetched page content enters the context. The location setting belongs to search and the token cap belongs to fetch.